**A confirmation's coverage stops at the input**

A confirmation covers a call's input and nothing that the call reads later. With async tools in Claude Managed Agents (beta), the agent calls tools from scripts, and other calls can run while one waits for you. Those calls can modify files, the shell's working directory and the shell's environment variables. When the confirmed call finally starts, the file or shell state it reads may differ from the state at the time of the request.